**Q: Our dashboard figures out whether a tool call was denied by searching the result text for certain phrases. It's ugly. Does the Claude Agent SDK for TypeScript offer anything structured?**

It does. Version 0.3.216 of the TypeScript SDK added `tool_result_meta`, a sidecar (extra metadata carried alongside the message content) on user messages. It holds two fields, `non_execution_kind` and `user_feedback`. The sidecar was introduced so that consumers can classify tool calls that were denied, interrupted or cancelled without string-matching the prose of the result. On 0.3.216 or later, replace the phrase search with a read of `tool_result_meta` on the user message.